An events team added Claude to its planning channel last week. Joelle, a new coordinator, needs to know why the team dropped a venue in the spring, and she has started copying months of old messages into a note so that Claude has the background.

She can skip the copying. In a public channel with Claude Tag, Claude can see the channel's full history, including messages from before Claude was added. Joelle can tag `@Claude` and ask what the team decided about the venue. Claude can also use any tools connected to that channel.

One limit applies. From a public channel, Claude cannot read anyone else's private channels or direct messages (DMs). If part of the venue discussion happened in a DM between two colleagues, Claude has no reach into it from the planning channel.